**Decision guide: what to change after a failed Update Project Tags call**

Update Project Tags is the Claude Admin API endpoint that sets or removes tags on a Claude project. It is in beta for eligible Claude Enterprise organizations. When a call fails, the HTTP status narrows the search, and `error.details.error_code` in the response body gives the endpoint's specific code.

**Is the status `404`?** Ask two questions. Did the request carry `anthropic-beta: ce-project-tags-2026-10-09`? Every request needs it, and while the SDKs and the `ant` CLI send it automatically, hand-built HTTP requests must set it themselves. Does the organization have access to project tags? Without access, the answer is also `404`.

**Is the status 403?** Look for the code `sandbox_egress_restricted`.

**Is the status 400?** The codes include `cmek_key_disabled`, `invalid_tag_value` and `tag_key_archived`. Two more concern tag keys that don't restrict values to a list, and they call for different choices:

| Code | Situation | Choice |
|---|---|---|
| `tag_value_archived` | The key accepts anything except its list's archived values, and you sent one. | Pick another value. Only a project that already has the archived value can keep it. |
| `too_many_unlisted_tag_values` | The key accepts any value but has hit its limit of different values that aren't on its list. | Reuse a value the key has had before, move to another tag key, or involve an owner. |

For the second code, involving an owner means asking them to switch the key to a list in claude.ai's settings and add the value to the list.

**Is it something else?** The general HTTP errors that any method can return also apply to this endpoint.